Something is off in Nadia's Claude Code session while she edits a marketing site, and she can't tell why. Her usual response is to quit and start over. She also remembers that switching models in older versions meant waiting, because the command was queued.

Claude Code 2.1.30, released February 3, 2026, addressed both annoyances. It added the `/debug` command, with which Claude helps troubleshoot the current session. It also changed `/model`, the command for choosing a model, to execute immediately instead of being queued.

```
/debug
/model
```

Rather than abandoning her work, Nadia types `/debug` in the misbehaving session so Claude can help investigate it. If she decides to change models, `/model` runs right away on 2.1.30 or later.